Porting a pottery studio's kiln-scheduling agent from Python to TypeScript, a developer carries over the number `300` for a five-minute wait on quiet conversations. The TypeScript worker needs a different value.

`EnvironmentWorker`, the SDK helper for self-hosted sandboxes in Claude Managed Agents (beta on the Claude API and Claude Platform on AWS), waits 60 seconds on an idle session by default before finishing with it. Each language spells the option its own way:

| SDK | Option | Five minutes | Limit off |
| --- | --- | --- | --- |
| Python | `max_idle` | `300` | `None` |
| TypeScript | `maxIdleMs` | `300_000` | `0` |
| Go | `MaxIdle` | `anthropic.Ptr(5 * time.Minute)` | `new(time.Duration)` |

The TypeScript port should set `maxIdleMs` to `300_000`. In all three languages, time that a session spends idle with a `requires_action` stop reason isn't counted toward the limit.